**Q: I'm new to plugin-dev and want to copy its doc-comment style for my first slash command. What headings does the big comment at the top use, and in what order?**

In the command template from the plugin-dev plugin's command-development skill, the HTML comment that documents a Claude Code slash command opens with four metadata fields. The template fills them with sample values:

```markdown
<!--
COMMAND: command-name
VERSION: 1.0.0
AUTHOR: Team Name
LAST UPDATED: 2025-01-15
-->
```

In the full template, the comment stays open after those fields and continues through eight headed sections in this order: PURPOSE, USAGE, ARGUMENTS, EXAMPLES, REQUIREMENTS, RELATED COMMANDS, TROUBLESHOOTING and CHANGELOG. The closing `-->` comes after the CHANGELOG entries, and the command implementation follows it.